**Code review: a teammate's Claude Sonnet 5.6 PR sets `top_k` and uses `any` for tool choice. Approve?**

Request changes on both points, since each can return a 400 error from the Messages API.

Claude Sonnet 5.6 requests should leave out all three sampling parameters: `temperature`, `top_p` and `top_k`. Remove `top_k` from the request, and check that the other two aren't being sent either.

Tool choice has two usable values on Claude Sonnet 5.6, `auto` and `none`. The values `any` and `tool` force tool use, which returns errors on this model. Where the code depended on forcing a call, it needs an alternative to forced tool use in place of `any` or `tool`.